**Where do the logs go? I started a self-hosted Claude Managed Agents server and can't find a log file anywhere.**

The server writes its log to standard error. If you run it under Docker, Kubernetes, or a service manager, that system collects the log from standard error, so look there.

To get the log lines into an OpenTelemetry collector as well, set this environment variable for the server:

```
OTEL_LOGS_EXPORTER=otlp
```

With that value, the server also sends its log lines to your collector, in addition to writing them to standard error. Be aware that those lines can identify people, so the collector receives that information too.